Unless the application says so, Claude finds a tab spawned by a click only by calling `list_tabs`. The Claude API's browser use tool (`browser_toolset_20260801`) lets the click's own result, sent with `"toolset_name": "browser"`, announce it. The `content` pairs an acknowledgment such as `{"type": "text", "text": "Clicked element ref_5."}` with a `browser_state` block. That block's `tabs` covers every open tab, with `"active": true` on whichever the executor kept in front, and the new tab is named in a `tab_opened` state change:

```json
"state_changes": [{ "type": "tab_opened", "tab_id": "tab-2" }]
```